**Q: My agent runs on Claude Fable 5.2, and users sometimes wander off for a few minutes mid-conversation. Is the plain 5-minute prompt cache still my cheapest option?**

In Anthropic's 20-issue triage test on Claude Fable 5.2 (`high` effort, list prices), it won only when there were no pauses. The test compared it with the 1-hour cache and with a 5-minute cache kept warm by `max_tokens: 0` keep-alive requests. Mean USD per session:

| Schedule | 5-minute | 1-hour | 5-minute with keep-alive |
| --- | --- | --- | --- |
| No pauses | $2.18 | $2.66 | $2.23 |
| 10% of turns paused | $4.16 | $2.82 | $2.29 |
| Every turn paused 6 minutes | $20.36 | $2.61 | $2.50 |

On both paused schedules shown, keep-alive requests came out cheapest.